# Worked example: a literature review with Claude Science on a Max plan

A researcher on a Max plan wants a review of papers on a protein family and decides to use Claude Science, the set of science plugins in Claude.

**Setup.** She confirms that **Create and edit files** and **Use the internet while making files** are both on, then adds **Claude Science: Life sciences**. With those two settings on, Claude connects the PubMed, bioRxiv, Clinical Trials, and ChEMBL connectors, each of which lets Claude use an outside service. Pro and Ultra plans work the same way. On a Team or Enterprise plan, Claude could connect them for her when an Owner turns on **Claude Science: Life sciences**.

**Starting the work.** She also has the **Claude Science** plugin, from the **Claude Science: Research and analysis** set. Its skills are sets of instructions that Claude loads, and she uses one by asking for what she wants: "Use Claude Science to review the literature on this topic." For a follow-up task she has two choices. She can let Claude load a skill when the task calls for one, or she can type `/` in the message box and select one herself.

**During the search.** Because she is looking for papers, Claude may offer connectors that search papers in her field.

**Afterward.** Months later she removes the **Biomedical literature** plugin, which covers PubMed and bioRxiv. Removal lets her choose which of the plugin's connectors go with it. She removes bioRxiv and keeps PubMed, and Claude can still use PubMed.